GKE 1.35 and GKE 1.36 (from 1.36.3-gke.1767000 onward) are the Google Kubernetes Engine versions that the `cma-sandboxes` Helm chart for Claude Managed Agents (beta) supports. Because sandboxes can fail after an automatic move to the next minor version, the cluster also needs a maintenance exclusion that blocks minor version upgrades. An exclusion can't outlast the end of support for the cluster's minor version. Before it ends, perform the upgrade yourself by following "Upgrading a GKE cluster" in the chart's install guide.